Provenance metadata, in the context of Anthropic's Compliance API, means four values kept beside every exported record to support chain of custody. The first is the source endpoint, such as `/v1/compliance/activities` for Activity Feed records. The second is the set of query parameters sent with the request, the third is the timestamp of the export run, and the fourth is a content hash. That hash is computed for each record, and the exporting integration stores it in its own archive along with the other three values.